**I'm a new assistant corporate secretary and want to come prepared. What will the claude-for-legal written-consent skill ask me at the start?**

Step 1 of the skill, which belongs to the corporate-legal plugin in Anthropic's claude-for-legal repository, identifies the action that the board needs to approve. Claude is told to gather five items. You give a one-sentence description of what is being approved, then any supporting detail, such as the name of the officer being appointed, the amount and price of an equity grant, or the counterparty and value of a contract. Next come the effective date (today or a specific date) and the signatories (the full board or a specific committee). Finally, it asks whether any director has a conflict, meaning a material interest in the action.